To keep text from jumping on screen, the author of a podcast show-notes generator wrote a diff routine that compares the text shown during generation with the finished draft and animates any rewritten words. The tool runs on Claude Managed Agents with live previews, which stream `event_delta` fragments ahead of the buffered `agent.message`, the complete event emitted after the model request finishes.

The diff has no rewrites to find. Joining `delta.content.text` in arrival order, keyed by `(event_id, index)`, is guaranteed to yield a prefix of `content[index].text` in the buffered event. What was already displayed is the beginning of the final text.

That prefix can be shorter than the whole, because the server may shed deltas under load. The generator should match the `agent.message` by `id`, discard the accumulated preview and render the message's content, which at most adds the missing tail.